**`messages.3.clear_at: Extra inputs are not permitted`. Did I misspell the field?**

The spelling is fine; this is the error the Claude Messages API gives when the beta header is missing. `clear_at`, which can limit a system message to a single turn, is in beta. Send `mid-conversation-system-clear-at-2026-08-21` in the `anthropic-beta` header. In the Python SDK:

```python
client = anthropic.Anthropic()

response = client.beta.messages.create(
    model="claude-opus-5-6",
    max_tokens=4096,
    messages=[
        {"role": "user", "content": "Draft a short status update on the migration."},
        {
            "role": "system",
            "clear_at": "next_user_message",
            "content": "Keep this reply under 50 words.",
        },
    ],
    betas=["mid-conversation-system-clear-at-2026-08-21"],
)
```

Amazon Bedrock's InvokeModel API (`bedrock-runtime`) takes the value elsewhere: add it to the `anthropic_beta` array in the request body instead of a header.